Clients of a self-hosted Claude Managed Agents deployment are stopped while you redeploy an older release, and they should stay stopped until an agent has proven that it can run a command. To get that proof, bring back the port-forwards and workers that you shut down, open a new session, and have the agent execute something. Success means that clients can resume, and a failure here or in a previous step calls for troubleshooting the deployment. This test session is how you verify a rollback.